Core-request evals, as defined in Anthropic's "A guide to the anatomy of effective commerce agents" (September 2, 2026), cover the requests that make up the bulk of a commerce agent's traffic: simple lookups, multi-constraint requests, product and plan questions, and multi-intent messages. The guide includes them because a failure there affects most sessions. For the questions, each eval should confirm that every price, availability, and attribute traces back to returned data, and that the agent says when data is missing rather than inventing it.